The first request of the API download for Anthropic's zero data retention (ZDR) eligibility list also works as an update check. Send it again and compare the ID that comes back with the ID of the version your company holds. A different ID tells you that a new version exists, so download the new file. Use that file for the end customers (your own customers on Claude Platform) whom you haven't yet marked as eligible.